# The options object in the Python and TypeScript Agent SDKs

The Claude Agent SDK gathers an agent's configuration in one place. A Python program builds a `ClaudeAgentOptions` instance, and a TypeScript program supplies an `options` object in its call to `query`, the entry point that runs the agent. Every customization shown below sets a field on that same object, so the fields can be combined.

The fields below mean the same thing in both languages and differ in naming convention:

| Purpose | Python (snake_case) | TypeScript (camelCase) |
| - | - | - |
| Pre-approve tools | `allowed_tools` | `allowedTools` |
| Set the level of human oversight | `permission_mode` | `permissionMode` |
| Supply a custom system prompt | `system_prompt` | `systemPrompt` |

Capabilities such as web search and terminal access come from named tools. `WebSearch` lets the agent search the web:

```typescript
options: {
  allowedTools: ["Read", "Glob", "WebSearch"],
  permissionMode: "acceptEdits"
}
```

`Bash` lets it run commands in the terminal:

```typescript
options: {
  allowedTools: ["Read", "Glob", "Bash"],
  permissionMode: "acceptEdits"
}
```

A system prompt is a plain string in its own field:

```typescript
options: {
  allowedTools: ["Read", "Glob"],
  permissionMode: "acceptEdits",
  systemPrompt: "You are a senior Python developer. Always follow PEP 8 style guidelines."
}
```

Translating between languages changes the field names while the values stay as they are. The terminal example becomes `ClaudeAgentOptions(allowed_tools=["Read", "Glob", "Bash"], permission_mode="acceptEdits")` in Python. In all of these, `acceptEdits` auto-approves file edits, and the allowed-tools list pre-approves its entries without blocking other tools, which stay subject to the permission mode.